While reviewing a teammate's pull request, Marcus notices that a nightly script for fetching Claude artifact counts sends only an authorization header. He remembers seeing a version line in a similar call and wonders whether the script is incomplete.

The script calls the Claude API's Get Artifact Activity endpoint, `GET /v1/organizations/analytics/artifacts`, which reports the artifacts an organization created on one UTC day. On this endpoint the `anthropic-version` header is optional, so its absence is allowed. If the team wants to send it, the reference request uses the value `2026-10-21`:

```bash
curl -G https://api.anthropic.com/v1/organizations/analytics/artifacts \
    -H 'anthropic-version: 2026-10-21' \
    -H "Authorization: Bearer $ANTHROPIC_API_KEY" \
    -d 'date=2026-09-01'
```

What Marcus does need to confirm is that the script passes `date` in YYYY-MM-DD form and uses an API key with the `read:analytics` scope.